**Approving or refusing a paused tool call in Managed Agents (Python)**

When an agent in Claude Managed Agents wants to use a tool and the call is waiting on approval, the client has to report a yes or a no. It takes the `id` of the tool-use event, `call.id`, places it in `tool_use_id`, and sets `result` to `"allow"` to approve or `"deny"` to refuse. Posted with the Python SDK's beta `sessions.events.send`, that payload has the type `user.tool_confirmation`.

```python
approve = {"type": "user.tool_confirmation", "tool_use_id": call.id, "result": "allow"}
refuse = {"type": "user.tool_confirmation", "tool_use_id": call.id, "result": "deny"}
```